A greenhouse-advice app answers growers' questions without trouble, but its new deploy script cannot publish a skill or create a staging workspace. The script shares the app's role on Claude Platform on AWS, which carries the `AnthropicInferenceAccess` managed IAM policy.

Both failures match what that policy leaves out. It covers synchronous and batch model calls plus the `Get*` and `List*` read wildcards, and it does not grant:

- File creation or deletion
- Skill management
- User profile management
- Workspace mutation
- Encryption key management
- Telemetry destination management
- Any Claude Managed Agents write action (create, update, archive, delete, process or rotate)

The deploy script needs a custom policy naming the missing actions, here `aws-external-anthropic:CreateSkill` and `aws-external-anthropic:CreateWorkspace`. Because `CreateWorkspace` is account-scoped, it is allowed on `Resource: "*"`. For inference together with every Managed Agents action, the managed policy to attach is `AnthropicLimitedAccess`.